`Review` is the main grid in the Google Sheets output of the tabular-review skill, which belongs to the corporate-legal plugin in Anthropic's claude-for-legal repository. Row 1 is the work-product header in a merged cell. Row 2 carries the column labels. From row 3 onward there is one row per document. Column A holds the document name or link, and columns B onward hold one column for each column in the review schema.